**An internal runbook from mid-2024 lists a single "tokens per minute" cap for the Claude Messages API. Can I still plan capacity around that?**

That figure describes a limit that was replaced. On November 20, 2024, Anthropic updated the rate limits for the Messages API, removing the tokens per minute limit and introducing new input tokens per minute and output tokens per minute limits.

For planning, estimate the two sides separately: the tokens you send to Claude each minute, and the tokens Claude generates each minute. A summarization job with long prompts and short replies presses mostly on the input limit, while a drafting job with short prompts and long replies presses mostly on the output limit. Update the runbook with both numbers.